Priya manages firewall rules for a logistics company. The platform team wants to run Claude agent sessions inside the company's own Kubernetes cluster, and she has to know which registry the nodes will contact and which image version will arrive.

The team is installing the self-hosted sandboxes of Claude Managed Agents, which run one gVisor pod per session and install with the Helm chart `cma-sandboxes`. The chart uses two images, one for the dispatcher and one for the sandbox pods. By default it pulls both from `us-docker.pkg.dev/anthropic-public-registry/sandboxes`.

No separate image version needs tracking. The chart's own version is the release's version, and the chart uses it as the tag of both images. Whatever the team passes to `helm install --version` is therefore the tag that the cluster pulls, unless the settings file names a mirror in `image.registry`, another tag in `image.tag`, or the image digests.